Having written a wrapper tool that groups lookups for his sailing-club assistant, Owen is about to delete the individual weather and time tools from the request, reasoning that the wrapper now covers them.

He should keep them. In the Claude Cookbook's batch tool pattern (March 5, 2025), the batch tool, a meta-tool that wraps several invocations of other tools, is passed alongside the regular tools rather than replacing them. With the Anthropic Python SDK, where `weather_tool`, `time_tool` and `batch_tool` are his three tool definitions and `client` is an `Anthropic()` instance:

```python
response = client.messages.create(
    model="claude-sonnet-5-5",
    messages=[{"role": "user", "content": "What's the weather and time in San Francisco?"}],
    max_tokens=1000,
    tool_choice={"type": "auto"},
    tools=[weather_tool, time_tool, batch_tool],
)
```

With all three offered and `tool_choice` set to `auto`, Claude can wrap the calls in `batch_tool` or call the two tools directly in parallel. In the recipe's recorded run, `claude-sonnet-5-5` chose the direct calls.